Five kinds of Android app are sketched as high-level Zoom Video SDK scenarios in one short file: an education small-group Android client, field operations collaboration, support escalation with media, a creator live session app, and a telehealth mobile room. That file is `partner-built/zoom-plugin/skills/video-sdk/android/scenarios/high-level-scenarios.md` in the GitHub repository anthropics/knowledge-work-plugins. It belongs to the video-sdk skill of the partner-built Zoom plugin for Claude, which helps users plan, build and debug Zoom integrations.